Sasha is wiring API tracing into Datadog for a customer chat backend and wants the setup to match what the Console does. On the same Mac, Sasha also needs to install `ant` and remembers an extra macOS step from older instructions.

The `/claude-api` skill in Claude Code was updated on both topics in version 2.1.314. Its Datadog setup for API tracing now sends this header, as the Console does:

```
dd-llmobs-enabled: true
```

Its `ant` install instructions also drop the macOS `xattr` step, which was outdated. Following the skill from 2.1.314, Sasha gets a Datadog setup that includes the header and install instructions with no `xattr` step. A tracing setup written from an earlier version of the skill can be compared against that header line.